**`clear_tool_uses_20250919`**

`clear_tool_uses_20250919` is a Claude API context editing strategy that removes old tool results once a threshold is exceeded. Its `trigger` field sets the input-token threshold, `keep` sets how many recent tool uses are retained, and `clear_at_least` takes an input-token amount. The entry goes in the `edits` list of `context_management`. The Python example below comes from the Claude Cookbook demo for Claude Sonnet 4.6 (May 22, 2025, context management in beta), whose 5,000-token trigger was deliberately low.

```python
{
    "type": "clear_tool_uses_20250919",
    "trigger": {"type": "input_tokens", "value": 5000},
    "keep": {"type": "tool_uses", "value": 2},
    "clear_at_least": {"type": "input_tokens", "value": 2000},
}
```